**Reacting just before Claude uses a tool**

Counting how many tools Claude uses in a Claude Code session takes code that runs right before every tool use without blocking it. In a mod, that moment is exposed as the `tool.call` event. The handler below adds one to a counter and finishes with `return next(e)`, which forwards the event so the tool still executes normally. Mods are plugins with a hooks module and need Claude Code v2.1.287 or later.

```javascript
let calls = 0

export function register(on) {
  on('tool.call', async ($, e, next) => {
    calls += 1
    return next(e)
  })
}
```